**Cheapest effort setting on Fable 5: what do I save, what do I lose?**

In Anthropic's tests of Claude Fable 5, `low` effort cut the cost per task by a third to a half, and the score dropped by 1 to 3 points. Those figures come from four benchmarks: WideSearch, DeepWideSearch, BrowseComp and GDPval. Effort is the request-level control that exchanges cost for intelligence.

Don't carry that small loss over to other work. Across Anthropic's wider measurements, lower effort scored up to 34 points worse, depending on the task and the model. If 1 to 3 points is too much, Claude Fable 5 at `medium` matched the default's accuracy on the same four benchmarks for about 70% to 87% of the default's cost.